**My understanding is that the Grafana MCP Server can add and remove annotations, not just read them. Is that correct?**

Yes, that matches its tool list. The Grafana MCP Server, a plugin that can be added to Claude from the marketplace on claude.com, includes `create_annotation` and `delete_annotation`, which are named for adding and removing annotations. On the reading side it offers `get_annotations` and `get_annotation_tags`, named for retrieving annotations and annotation tags. Watch the spelling when you refer to them: `get_annotations` is plural, whereas `create_annotation` and `delete_annotation` use the singular form, and `get_annotation_tags` pairs the singular "annotation" with the plural "tags".